`payload.object` is where event details sit in the Zoom webhook body handled by the Zoom plugin's Express example in Anthropic's knowledge-work-plugins repository. The body carries two fields, `event` and `payload`. The handler reads `payload.object.topic` for `meeting.started` and `payload.object.uuid` for `meeting.ended`, and it hands the whole `payload.object` to a recording processor for `recording.completed`.

```javascript
const { event, payload } = req.body;

switch (event) {
  case 'meeting.started':
    console.log(`Meeting started: ${payload.object.topic}`);
    break;
  case 'meeting.ended':
    console.log(`Meeting ended: ${payload.object.uuid}`);
    break;
  case 'recording.completed':
    processRecording(payload.object);
    break;
}
```